**Who works out the fix?**

An engineering lead opens a privacy review of her team's feature and finds a problem listed with her name beside it. She scrolls down looking for a technical design that she can implement and finds none. Was something left out?

Nothing is missing. The review is a Privacy Impact Assessment (PIA) drafted by the pia-generation skill in the privacy-legal plugin of Anthropic's claude-for-legal repository, and that skill does not design mitigations, meaning the controls that reduce a risk. In its own words: "It describes what needs mitigating; engineering designs the fix."

The handoff to the product team is still specific. It is a conditions list with owners and deadlines, worded like the skill's example: "add audit logging to the admin panel's location lookup, owner: [eng lead], before launch." How to build such a control is for her team to design.